**Habit says grant roles at the vault level. Fine for Anthropic's app when setting up Claude's customer-managed keys?**

The setup calls for a narrower scope. For customer-managed encryption keys (CMEK) on Claude Platform or Claude Enterprise, Anthropic's service principal (`anthropic-cmek-client-us`) gets the role **Key Vault Crypto Service Encryption User** on the single key, not on the vault. In the Azure CLI, the scope is the vault's resource ID with the key path appended:

```bash
--scope "${VAULT_ID}/keys/<your-key-name>"
```

`VAULT_ID` holds the ID that `az keyvault show --name <your-vault-name> --query id -o tsv` returns. In the Azure portal, the equivalent is to open the key itself and use its **Access control (IAM)** tab. The role lets Anthropic's application read the key's metadata and use the key to wrap and unwrap other keys.